**Which pip package do I need for Foundry? I went looking for a separate Anthropic Foundry library for Python.**

A separate library isn't needed. Foundry support is part of the Anthropic Python SDK itself, so the install command is the one for the `anthropic` package:

```bash
pip install anthropic
```

After installing, bring in the Foundry client class with this line:

```python
from anthropic import AnthropicFoundry
```

`AnthropicFoundry` is the client you use for Foundry in place of the `Anthropic` class. The same package also exports `AsyncAnthropicFoundry`, the asynchronous version of the client, imported with `from anthropic import AsyncAnthropicFoundry`.